`srt-proxy` is the standalone HTTP proxy of Anthropic's Sandbox Runtime. An embedding host runs a workload elsewhere, such as in a VM, a container or another sandbox, and points that workload's traffic at the proxy. The proxy serves a single sandboxed client. As a result, a client that uses up all of its slots, for example its TLS-terminated tunnels, denies service only to itself.